The initiating-coverage skill belongs to the equity-research vertical plugin in Anthropic's GitHub repository anthropics/financial-services. It creates institutional-quality equity research initiation reports, meaning the first-time coverage reports written on a company. The work is divided into a 5-task workflow: (1) company research, (2) financial modeling, (3) valuation analysis, (4) chart generation and (5) final report assembly. Each task has its own specified deliverables, such as markdown documents, Excel models, charts or a DOCX report.